**After moving to Claude Code 2.1.333, my mod's tests that compare `next.origin` exactly started failing. I assume the object gained fields?**

It did. A mod is plugin code that calls Claude Code through `$`, and on a mod's own `$` calls, version 2.1.333 added `pluginId` to `next.origin`, along with `isOfficial` where it applies. The changelog warns that mod tests comparing that origin exactly need the new fields, so update your expected values.

The same release made a second addition. On the events of a mod noun, which is something a mod provides for mods to call, `next.origin` gained `agentId` and `tool_use_id`. With those two fields a hook can tell which subagent or tool call asked.